**Q: Is there anything for Claude that works with Strava? I couldn't tell if it's a real listing or something people hack together.**

It's a real listing. Strava appears in the Claude marketplace on claude.com, at claude.com/marketplace/plugins/strava, and its one-line description reads "Analyze, summarize, and explore your Strava data." To add it, you use the "Add to Claude" link on that marketplace page, which opens in a new tab. The description names three jobs: analysis, summaries and exploration, and in each case the subject is your own Strava data.